The `report.html` embed, meaning the data packed into a report by the hillclimb eval tooling for Claude Platform, does not carry very large tool payloads in full. Any tool payload bigger than 24 KB is clipped in the embed. The clipped payload comes with a pointer to the trace file, which tells the reader of the report where to look next.